A school network's technology coordinator has verified the network's email domain and linked its Claude and Claude Console organizations together. With the login provider's details open in another tab, he is unsure where to enter the connection, or whether each organization needs its own.

The settings for configuring single sign-on (SSO) for Claude are in the Authentication section. That section is where he configures the primary SSO connection, along with the policies that apply across multiple joined Claude or Console organizations. Because his organizations are joined under one parent organization, the entity that stores shared SSO settings, they share the SSO configuration he sets there. After SSO is configured, he can choose how users are provisioned to the organization.